"Link check complete, now how do I tell the agent?" asks the developer of a blog-maintenance tool, whose PHP crawler ran at the agent's request.

In Claude Managed Agents, the answer to a custom tool call (a tool that your own code executes) is a `user.custom_tool_result` event. With the PHP SDK's beta sessions client it is an array of three keys. `'type'` is `'user.custom_tool_result'`. `'customToolUseID'` carries the `id` of the `agent.custom_tool_use` event being answered. `'content'` is an array of blocks.

```php
$client->beta->sessions->events->send(
    $session->id,
    events: [
        [
            'type' => 'user.custom_tool_result',
            'customToolUseID' => $event->id,
            'content' => [['type' => 'text', 'text' => 'Found 3 broken links.']],
        ],
    ],
);
```

Two conditions come first. This event must never be sent for a call whose `evaluated_permission` is `deny`, and when the value is `ask`, the call must be confirmed before the crawler is run.